**Q: What usually triggers Claude Code's `Refusing to use <path> as an isolation worktree` error, and what's the actual risk? It's a separate directory, after all.**

In most cases the directory's git metadata resolves into your main checkout, so it's separate on disk but not to git. For example, the directory's `.git` file may point at the main repository's own `.git` directory, or a `core.worktree` redirect may make git resolve its working tree to the main checkout.

The risk is that git commands land in the wrong place. Run from such a directory, an ordinary command like `git reset --hard` would act on the main checkout instead of the worktree. A worktree exists to give a session its own copy of the files to edit, so Claude Code declines that directory.